**`CLAUDE_CODE_USE_MANTLE`: where to set it**

`CLAUDE_CODE_USE_MANTLE` is the Claude Code variable for using the Mantle endpoint of Amazon Bedrock, and it works only when it reaches the Claude Code process. If `/status` does not show `Amazon Bedrock (Mantle)` after you set it, there are two remedies. First, confirm that the variable is exported in the same shell where you launched `claude`. Alternatively, set it in the `env` block of your Claude Code settings file.